**Q: A colleague told me the data-visualization skill in Anthropic's Data Analyst plugin discourages pie charts and isn't much kinder to donuts. True?**

**A:** Your colleague has it right. The skill, found in anthropics/knowledge-work-plugins, says to avoid pie charts and use bar charts instead, on the grounds that "Humans are bad at comparing angles." Its exception needs two conditions together: fewer than 6 categories, and exact proportions mattering less than a rough comparison.

Donut charts are rated slightly better than pie charts, but the skill says they have the same fundamental issues. It limits them to a single KPI (key performance indicator) display at most.